**The `service_account` execution identity (Claude Managed Agents)**

`{"type": "service_account"}` is one of the values that `execution_identity` accepts in the Claude Managed Agents Create Agent request (`POST /v1/agents`, a beta endpoint that needs the `anthropic-beta` value `managed-agents-2026-04-01`). It selects the Anthropic-managed service account, which is the default execution principal for the agent's runs. The object carries no identifier, so `type` is its only field. Leaving `execution_identity` out or sending null stores this same default.

```json
{
  "execution_identity": {"type": "service_account"}
}
```